**Q: First day with Claude Managed Agents. For a quick experiment, is a config file mandatory, or can one terminal command create an agent with tools?**

One command is enough. Anthropic's `ant` CLI creates the agent (a beta resource, hence `beta:`) from flags alone: a name, a model, and one `--tool` per tool.

```sh
ant beta:agents create \
  --name "Research Agent" \
  --model '{id: claude-opus-5-6}' \
  --tool '{type: agent_toolset_20260401, default_config: {permission_policy: {type: auto}}, configs: [{name: web_fetch, enabled: true}, {name: web_search, enabled: true}]}' \
  --tool '{type: custom, name: search_docs, description: Search the docs, input_schema: {type: object, properties: {query: {type: string}}}}'
```

The first entry is the agent toolset, `agent_toolset_20260401`. The second is a custom tool, `search_docs`, whose input schema has a string `query`. The web tools are enabled because a research agent needs the web; for other agents, set both to false.